Deliverable one of a Claude API cost-optimization pass with `/claude-api cost-optimize` is called the cost profile and plan. It gathers four things: the assumptions about scope, quality bar and baseline; the token profile; the levers chosen, each with the measured expectation it carries; and the levers deliberately skipped, with the reason for each. Deliverable two is the changes themselves, delivered as one diff per lever.